# Claude Code authentication messages that depend on the version

Three authentication messages in Claude Code read differently, or appeared wrongly, on particular releases.

## v2.1.265: a gateway error with no gateway policy

`Not signed in to the Cloud gateway — run /login.` normally means that an administrator's managed settings require the Claude apps gateway and the session has no gateway sign-in, for example because nobody has run `/login` since the policy reached the machine. Model requests fail until the user runs `/login` and completes the **Cloud gateway** screen.

A regression in v2.1.265 also produced this line on machines with no administrator requirement. It affected some LLM-gateway and proxy configurations that authenticate with an API key, `apiKeyHelper`, or custom headers. Updating to v2.1.266 or later is the fix, and the configuration can stay as it is.

## v2.1.261 through v2.1.283: a startup message without a named credential

On a machine that requires the gateway sign-in, Claude Code can exit at startup when an API credential is configured. These releases listed the candidates and did not say which one was in place:

```text
Administrator policy requires a Cloud gateway sign-in on this machine; the Anthropic-issued credential configured here (ANTHROPIC_API_KEY, ANTHROPIC_AUTH_TOKEN, or apiKeyHelper) is not used.
```

Anyone who sees this wording and cannot tell what to remove should update to v2.1.284 or later and start `claude` again.

## Before v2.1.235: a suspended account shown as an expired login

A Claude account on hold, meaning suspended, was reported as `Login expired · Please run /login`. Following that message's recovery steps cannot lift a hold. The message for this condition now begins `Your account is on hold`.